Ingrid wrote a reporting tool whose database queries sometimes run for minutes. It lives in an in-process MCP server that she created with `createSdkMcpServer()` in Claude's TypeScript Agent SDK. When an operator switches reporting off in her dashboard, she doesn't want Claude left waiting on a slow query.

Disabling the server with the `Query` object's `toggleMcpServer()` method handles this on Claude Code v2.1.286 or later. The server is disconnected, its tools are removed from the session, and any of its tool calls that are still running fail. Claude receives an error result for each of those calls immediately, without waiting for Ingrid's handler to return.

This applies whether she passed the server in `mcpServers` at startup or added it with `setMcpServers()`. She should expect error results in the conversation for calls interrupted this way.